A brewery's batch-log assistant has a cost spreadsheet that gives each turn one rate, based on the shortened history that Claude Haiku 5.5 answers from. On turns where the history gets condensed, the spreadsheet comes out low.

Those turns involve compaction at a token threshold on the Messages API, which produces a summary and then a reply. Each is priced by the size of its own prompt. The summary is written from the large prompt that reached the trigger, and Claude Haiku 5.5 charges long context prices above 100,000 prompt tokens. In Anthropic's October 21, 2026 test at the default 150,000-token trigger, all 3 summaries in every 45-request session had prompts over 100,000 tokens. The spreadsheet needs two lines for such a turn, one for the summary and one for the reply, each rated by its own prompt length.